The Zip plugin for Claude covers company setup in the Zip procurement platform as well as individual transactions. It can search the catalog and browse departments, locations, GL (general ledger) accounts, categories and other company settings. The plugin's Claude Marketplace listing adds that it can inspect workflow configurations and intake forms, which lets users see how requests are routed.